**Q: My understanding is that a Claude Code hook that fires before a tool call can only say yes or no. Can it do anything else?**

A: It can do more. The event is PreToolUse, and the plugin-dev hook-development skill says that such a hook executes before any tool runs and is used to approve, deny or modify tool calls. Its output looks like this:

```json
{
  "hookSpecificOutput": {
    "permissionDecision": "allow|deny|ask",
    "updatedInput": {"field": "modified_value"}
  },
  "systemMessage": "Explanation for Claude"
}
```

Inside `hookSpecificOutput`, `permissionDecision` takes one of three values: "allow", "deny" or "ask". The `updatedInput` object carries modified fields for the tool call. Outside that object, `systemMessage` holds an explanation for Claude.